A call-center analytics team has an old script that fetches files from Amazon S3 over plain HTTP. They point it at the customer-held bucket where Claude transcripts are stored under Enterprise Frontier Safeguards (EFS). The script's IAM policy allows the reads, yet each request is denied.

The bucket policy in the EFS CloudFormation template refuses unencrypted connections through its `RequireTls` statement:

```yaml
- Sid: RequireTls
  Effect: Deny
  Principal: "*"
  Action: "s3:*"
  Resource:
    - Fn::Sub: "${RetentionBucket.Arn}"
    - Fn::Sub: "${RetentionBucket.Arn}/*"
  Condition:
    Bool:
      aws:SecureTransport: "false"
```

Whenever `aws:SecureTransport` is `"false"`, every S3 action is denied, for any principal, on the bucket itself as well as on the objects in it. The team should switch the script to a TLS connection. Removing the statement is the wrong fix, because the bucket policy is not to be edited after the stack is deployed.